A binary that an agent will execute on Anthropic-managed infrastructure has to suit x86_64 (amd64) and Ubuntu 24.04 LTS, and the files that the agent works with have to fit within a disk of up to 10 GB. The memory ceiling is 8 GB. Each environment also carries its own network setting, either `limited` or `unrestricted`. These values describe the cloud sandbox in Claude Managed Agents (beta); a self-hosted sandbox has whatever your worker provides instead.